Anthropic's Streaming structured outputs page and the Streaming strict tool calls part of Strict tool use share the same scope: both describe only models later than Claude 5.5. Neither one documents Claude Mythos Preview, Claude Haiku 5.5, Claude Fable 5.2 or any other model with a version number of 5.5 or lower. On those earlier models, structured outputs stream in smaller pieces than on later ones. The Strict tool use warning about when to run tool calls still applies to all models.